**Review checklist for a `k12-lesson-plan-creation` social studies plan**

These checks compare a finished social studies lesson with rules in the `k12-lesson-plan-creation` skill, part of the GitHub repository anthropics/k12-teacher-skills.

**Citations**
- Sources were confirmed by web search, if Claude had it.
- A full URL appears only where it was verified to resolve during that session, and call numbers and catalog IDs appear only if verified.
- An unverified citation stops at the names of the archive and collection.
- Procurement details, search tips and alternate locations are absent, since the skill judges that they don't help a teacher mid-prep.

**Exit ticket (the closing student task)**
- Students answer the supporting question, which is the narrower question this one lesson investigates.
- The response is a claim plus one or two pieces of cited evidence.
- Its size matches the minutes remaining in the period, and it is never a take-home essay.
- There are 2–3 success-criteria bullets.

**If you adapt this lesson (the last part of the plan)**
- It names the 2–3 parts the lesson depends on, each as a noun phrase.
- The central organizer or source-work structure is among them.
- Every part has a one-sentence reason grounded in the standard.

**Output file**
- The plan's parts form the `sections` array of `lesson.json`.
- Blockquotes have become `callout` blocks, bold labels have become `labeled` blocks, and lists have become `bullets`, which are the renderer's block types for those formats.

The skill also asks that overall timing and the timing of each part be realistic, without overloading the lesson.